Kenji handles deployment for a photo-printing shop's backend, which uses Temporal. His team already runs other code on AWS Lambda, and his manager asks whether the Temporal pieces can be deployed and run there too.

The Temporal plugin for Claude has a skill for this, named `temporal-serverless`. As the plugin's marketplace listing describes it, the skill deploys and operates Temporal Workers on serverless compute, with AWS Lambda given as the platform, driven by the Worker Controller Instance (WCI). The description covers both parts of the manager's question, the deployment and the ongoing operation.

The listing says to use the skill when the user mentions terms such as "serverless worker" or "Temporal serverless". Kenji adds the plugin with "Add to Claude" at claude.com/marketplace/plugins/temporal, then asks Claude for help deploying a serverless worker on AWS Lambda.